At her office computer, Nadia taught Claude her release-note format and linked it to her team's files using the Claude desktop app. Tonight the developer is on a train with only her phone, and tomorrow she plans to work in Claude Code. She dreads repeating the setup twice.

She doesn't have to. Connectors (access to a tool or data source), skills (instructions for doing a task your way), and plugins (packages of these) that are added in claude.ai or the Claude desktop app are saved to her account. They are available in chat on the web, desktop, and mobile wherever she signs in.

Claude Code picks them up too, on the condition that she signs in there with the same account. On both the phone and in Claude Code, her step is to sign in with the account she used at the office.